From 32 minutes to 13 on its longest claims workflow, roughly 30% lower cost per task across every workflow tested, and completion at 100%: one customer quoted by Anthropic reported these results without changing its prompts. The customer's agents operate inside healthcare and insurance systems that lack an API. It said the numbers came from running on the new computer use tool, the Claude Platform tool that lets agents operate software from screenshots.